**Q: Do filters like `type:thread` get rewritten for chat?**

Some do. In Anthropic's enterprise-search plugin (anthropics/knowledge-work-plugins), `~~chat` is the placeholder for the connected chat tool, and the search-strategy skill maps enterprise filters to its syntax:

| Enterprise filter | ~~chat syntax |
|---|---|
| `from:sarah` | `from:sarah` or `from:<@USERID>` |
| `in:engineering` | `in:engineering` |
| `after:2025-01-01` | `after:2025-01-01` |
| `before:2025-02-01` | `before:2025-02-01` |
| `type:thread` | `is:thread` |
| `type:file` | `has:file` |

Both `type:` filters change form: `type:thread` becomes `is:thread` and `type:file` becomes `has:file`. A `from:` filter can keep the name or use a user ID. The `in:`, `after:` and `before:` filters carry over unchanged.